`updated_at`, a read-only string on the `anthropic_telemetry_destination` data source in Anthropic's Terraform provider, is the time of the last change to the OpenTelemetry destination's configuration or state. Changes to `delivery_health`, the record of recent delivery results, leave it alone. Any update that sets a header value changes it, even if the value matches the previous one. An update that changes the destination's workspace list also changes it, whereas adding or removing a single workspace on that list does not.